Connection pooling in the Anthropic Ruby SDK works at the level of the `Anthropic::Client` instance. A pool is a set of HTTP connections that requests check out, and each client has its own with a default size of 99. Two clients mean two pools. For that reason the recommendation in most settings is to create the client once for each application and send Claude API requests through it.

```ruby
# Created once for the application
anthropic = Anthropic::Client.new
```